**`uvicorn` and `npm run dev` for the ACME Tickets demo**

`uvicorn entertainment.api.main:app` is the command that starts the API of the entertainment demo (ACME Tickets) in anthropics/commerce-agents by hand, on port 8003. `npm run dev` starts each web app: the storefront on port 3003 and the merchant portal on port 3103. Run `npm ci` in `examples/` before any of these commands.

```bash
uvicorn entertainment.api.main:app --app-dir examples --reload --port 8003
(cd examples/entertainment/storefront-web && npm run dev)     # :3003
(cd examples/entertainment/merchant-web && npm run dev)       # :3103
```